**What's the safe way to add one more secret env var to the Compose stack for self-hosted Claude Managed Agents without knocking the server over?**

It takes three steps:

1. In `docker-compose.yml`, add the variable's name to the `environment:` list of the `cma-server` service. The container receives only the variables on that list.
2. Set the value in `.env`.
3. Run `docker compose up -d`. A plain restart won't do, because it doesn't reread `.env`.

One risk to your uptime is using this route for an ordinary setting. Unless Anthropic's instructions say to, don't define a variable for a setting that belongs in `compose.config.yaml`. If that file depends on the setting, `docker compose up` can fail and leave the server down.

An upgrade replaces `docker-compose.yml`, so redo step 1 in the new release's file before you start its stack.